**Handling a large number of tools**

A Claude Agent SDK application can start with one custom tool, such as a temperature lookup, and grow to cover databases, external APIs and domain-specific logic across many tools. At that scale, the approach is to have tools loaded on demand. The feature that provides on-demand loading is called tool search.